# Anatomy of a Claude Code session: tools, turns, subagents and transcripts

Work in Claude Code is built from a few nested units. The smallest is the **tool**, an action Claude can take. Reading a file, editing code, running a shell command, searching the web and spawning a subagent are all tools. Every tool use hands back a result, and that result shapes Claude's next decision in the agentic loop, the cycle of gathering context, acting, verifying and repeating. A Claude with no tools could only answer in text, so tools are the reason Claude Code is agentic.

One level up is the **turn**, a single complete response from Claude. It opens when you send a message and closes when Claude finishes responding. Any number of tool calls can happen between those two points. The agentic loop describes the inside of one turn, and a session is made of many turns. Stop hooks fire as each turn ends.

Within a turn, Claude may delegate to a **subagent**, a specialized AI assistant with its own context window, a custom system prompt, specific tool access and your permission rules. The subagent handles the delegated task and sends a summary back to the main conversation. Explore, Plan and general-purpose are among the built-in subagents.

The **transcript** is the stored record of the session's conversation. By default it is written to this path:

```
~/.claude/projects/<project>/<session-id>.jsonl
```

When you resume, Claude Code reads that file back, which lets a conversation carry on after the session has ended. The transcript viewer shows the same conversation on screen.